Claude, Anthropic's AI assistant, should not be relied on as a singular source of truth. Users should also carefully scrutinize any high-stakes advice that Claude gives them. Both recommendations follow from the fact that Claude can occasionally hallucinate, meaning that it produces incorrect or misleading responses, and those responses may look correct even when they are very mistaken.